**Desktop isolation checklist for the computer toolset**

Desktop isolation is the first safety step for the SDK computer toolset (beta, Claude Python and TypeScript SDKs), and it applies before a driver touches anything other than a throwaway machine. It consists of these parts:

- Each session gets a dedicated container or VM with minimal privileges.
- That environment holds no credentials and has no host mounts.
- Only the applications the task needs are installed in it.
- The code that calls the Claude API runs outside it.